Ski-resort staff want to ask Claude which lifts are running. The resort's Python programmer already has a status function, and would rather not describe its parameters a second time in a separate format.

In the Anthropic Python SDK, tools for the beta tool runner (which executes functions when Claude calls them) are ordinary functions with type hints and a docstring, decorated with `@beta_tool`:

```python
import json
from anthropic import Anthropic, beta_tool

@beta_tool
def lift_status(lift: str, area: str = "north") -> str:
    """Report whether a ski lift is running.

    Args:
        lift: Name of the lift
        area: Resort area, either 'north' or 'south'
    """
    return json.dumps({"lift": lift, "running": True})
```

The decorator inspects the function's arguments and docstring and derives the tool's JSON schema from them, so no schema is written by hand. With the async client, use `@beta_async_tool` and `async def` instead.